**Were the permission settings in Claude in Chrome considered finished when the pilot launched in August 2025? I assumed only the attack detection was still being worked on.**

They weren't finished. Anthropic said in its August 2025 announcement that it would develop more sophisticated permission controls for Claude in Chrome, its browser extension, and that it would base them on what the pilot taught it about how users want to work with Claude in their browsers.

At that point the extension already had two kinds of control. Site-level permissions let users grant or revoke Claude's access to specific websites at any time in the Settings, and action confirmations had Claude ask before high-risk actions like publishing, purchasing, or sharing personal data.